**There seem to be two ways to get Claude on Google Cloud. Do both let the API keep my conversation server-side?**

The feature you mean is message threads, a Messages API beta in which the server kept the conversation and later requests carried only new messages. At its launch on November 2, 2026, only one Google Cloud offering was listed: Claude Models on Google Cloud (Anthropic managed). The Google managed offering was not named.

The full list had four platforms:

- the Claude API
- Claude Platform on AWS
- Claude Models on Google Cloud (Anthropic managed)
- Claude in Microsoft Foundry

The beta header was `message-threads-2026-08-12`. A thread expired 5 minutes after its last request.